**Q: So advisors on Nevis have already doubled the number of clients they serve?**

Not according to Anthropic's case study, where doubling is an expectation for the future. Nevis, the Claude-powered AI platform for wealth management, expects the average advisor using it to save more than five hours per week. The company expects that, over time, this should enable advisors to go from 100 clients to more than 200 while maintaining the highest levels of service. For wealth management firms, the case study says this translates into the ability to grow assets under management while operations teams focus on higher-value client service rather than routine data entry.